The `dpa-review` skill in Anthropic's claude-for-legal repository checks who the user is before a Data Processing Agreement (DPA) is signed or countersigned. It tells Claude to read `## Who's using this` in the plugin's configuration file:

```
~/.claude/plugins/config/claude-for-legal/privacy-legal/CLAUDE.md
```

If the Role recorded there is Non-lawyer, Claude asks whether the user has reviewed the DPA with an attorney. The skill's instruction on what follows is firm: "Do not proceed past this gate without an explicit yes."